Hannah leads a small payments team and reviews the API costs each month. She sees that her design agent paid for a consultation with a more capable model, yet the log shows the advice as withheld. She wonders whether the team paid for guidance that never reached the agent, and she considers removing the setup.

The guidance did arrive. Her agent uses the advisor feature of Claude Managed Agents (beta header `managed-agents-2026-04-01`), in which a roster entry `{"type": "advisor", "model": ...}` lets the working model consult a stronger model inside a turn. For advisor models whose output Anthropic's policy withholds, developers see `[{"type": "redacted"}]` placeholder blocks. That redaction changes only what Hannah observes. The working model reads the advice in full whether the delivery is readable or redacted, so the design document it writes still benefits from the consultation.